**`timeout` on the `Bash` tool**

`timeout` is the millisecond time limit in the input of Claude Code's built-in `Bash` tool, and its limits depend on how the command runs. In the foreground it is capped at 600000 ms by default, and larger values are clamped. Combined with `run_in_background` on Claude Code v2.1.285 or later, it becomes the background time limit, which is 1800000 ms if omitted and is capped at 7200000 ms unless that cap is raised. Python Agent SDK code sees the value in the tool's input.

```python
{"command": "python3 -m venv .venv", "timeout": 600000}
```